**Our Ruby workers run with little memory, and we currently `File.read` everything before sending it to the Claude API. Is there a lighter way to upload?**

Give the SDK a path object instead of the contents. In the Anthropic Ruby SDK, passing a `Pathname` (Ruby's class for file system paths) to `anthropic.files.upload` avoids paging a large file into memory. It sends the file name as well.

```ruby
require "pathname"

anthropic = Anthropic::Client.new
file_metadata = anthropic.files.upload(file: Pathname("/path/to/file"))

puts(file_metadata.id)
```

Include the `require "pathname"` line before you use it. The call returns metadata about the upload, and `file_metadata.id` is the ID of the uploaded file.